A shell, file handling, file search and the web are covered by one entry in a Claude Managed Agents agent config. The shell is `bash`; the file tools are `read`, `write` and `edit`; searching uses `glob` and `grep`; the web side is `web_fetch` and `web_search`. Those eight tools together make up the prebuilt toolset whose type is `agent_toolset_20260401`. A developer who writes just `{type: agent_toolset_20260401}`, with nothing else, gets the full set of eight enabled, and the two web tools are part of it.